`agent_toolset_20260401` is the agent toolset type in Claude Managed Agents, and it can share an agent's `tools` array with an `mcp_toolset` entry for an MCP server. Its `default_config` sets the default permission policy, here `auto`. Its `configs` array adjusts tools by name; this Ruby SDK example disables `web_fetch` and `web_search` with `enabled: false`.

```ruby
tools = [
  {
    type: "agent_toolset_20260401",
    default_config: {permission_policy: {type: "auto"}},
    configs: [
      {name: "web_fetch", enabled: false},
      {name: "web_search", enabled: false}
    ]
  },
  {type: "mcp_toolset", mcp_server_name: "github"}
]
```